A chip designer's security group owns a scanner that inspects code bundles. They want it to pull the files of each Claude add-on, match them against user records, and be unable to alter anything if it misbehaves.

The scope built for this is `read:org_audit`, a read-only scope for security-audit integrations. On the Plugins API, which is limited to Claude Enterprise organizations, it grants every `GET` endpoint, including the archive download of a version's files:

```
GET /v1/organizations/plugins/{plugin_id}/versions/{version}/content
```

The same scope reaches the read endpoints of User management and of the Compliance API, so one key supplies both the plugin files and the user data. It permits no write of any kind. It also excludes marketplace validation, the check of marketplace content before connecting it, which takes `read:plugins` or `write:plugins`.